**Decision guide: matching a Claude model tier to the workload**

Use these questions to shortlist Claude models for a cost comparison, then price each one in cost per completed task on real traffic.

**Do two tiers both come close to saturating the work?** Then the lower tier may deliver the same result for much less. On one coding subset that Anthropic ran, Claude Fable 5.1 and the model one tier below it both largely saturated the tasks. The lower model, at its default effort, matched Claude Fable 5.1 at a fraction of the cost.

**Is the work high in volume, with outputs you can check?** The smallest Claude model fits here. On knowledge questions its cost per question was a fraction of what the model one tier below Claude Fable 5.1 cost, though its accuracy was markedly lower. It does not suit long agentic loops.

**Has the larger model been ruled out on token price alone?** Put it back on the list at reduced effort. In one coding subset, a model priced at twice the tokens of the tier below, set to `low` effort, equalled that tier's default-effort result for roughly 7% more per solved task. The price list would not have predicted so narrow a gap.

**Which tasks does the comparison use?** Choose the hardest tenth. The median task hides the differences between models, and failures by the cheap model drive the bill. Spend concentrates in the tail even without failures: two problems in a 20-problem research run accounted for 43% of the total.